**Our team runs Claude through Amazon Bedrock. Does Claude Code's ZDR apply to us?**

It does not. Zero Data Retention (ZDR) for Claude Code on Claude for Enterprise is limited to Anthropic's direct platform. When your Claude deployment is on Amazon Bedrock, the place to look is Amazon Bedrock's own data retention policies. The answer is the same for the other two cloud routes: deployments on Google Cloud's Agent Platform or on Microsoft Foundry should refer to the retention policies of those platforms. Don't assume that the Claude for Enterprise ZDR arrangement, where Anthropic doesn't store prompts and responses apart from legal and misuse exceptions, describes a deployment hosted on one of these three.